**Q: One-off 500s from the Claude API I can live with, but today they just won't stop. Where do I look before I start tearing apart my code?**

Go to Anthropic's status page at status.anthropic.com. It is the place to check when 500 Internal Server Error responses from the Claude API are persistent.

A 500, whose error type is `api_error`, is caused by a temporary Anthropic service issue or a bug in API processing. The first step is to retry with exponential backoff, and the Anthropic SDKs already do that for 5xx errors by default (`max_retries=2`). When the 500s continue after those retries, the status page is the next stop.